An architecture firm on Claude Enterprise bills its AI spending back to client jobs. Each job has a cost code. Some staff work inside projects, while others open standalone chats and sessions, and the internal-tools developer has been matching those loose conversations to jobs by hand each month.

The Usage and Cost Analytics API can do this grouping. Since December 16, 2026, it can break down usage and cost by tag, a label such as a cost code. The breakdown spans projects and also the chats and sessions outside them, which is the part the developer was reconciling manually.

With each job's cost code as a tag, the developer requests a report that includes chat and session tags and feeds the per-tag figures into billing. The capability is in beta and limited to eligible Claude Enterprise organizations, so the firm should confirm its eligibility first.